No sandbox of your own is needed for agent-generated code after moving from a Messages API loop to Claude Managed Agents (beta). Shell commands through bash, file operations and code execution all take place in the sandbox that belongs to the session, and built-in tools run there without your client executing them. To give an agent those tools, pass this argument to `client.beta.agents.create()` in Python; the type name `agent_toolset_20260401` identifies the built-in toolset.

```python
tools=[{"type": "agent_toolset_20260401"}]
```